Before his team installs any add-on, Tomasz, an engineering lead at a company that makes lab instruments, likes to know who published it. A developer on his team had asked for a Claude plugin to help with their Slint interface code, and Tomasz went to check where it came from.

The plugin was Slint AI Plugins, and its listing in the Claude marketplace shows the developer tier as Verified. The listing explains the term: "Verified plugins come from developers whose identity Anthropic has verified." That statement concerns the developer's identity, which was the question Tomasz had, and a "Learn more" pointer sits beside it.

The same listing files Slint AI Plugins under two categories, Engineering and Code. Tomasz recorded the Verified tier and both categories in his notes on the request.